# Worked example: three settings from one Claude Code mod, none applied

Dana writes a Claude Code mod named `first-mod` whose `settings.read` hook answers when Claude Code reads settings. It returns an `env` entry and two other keys, and none of them takes effect.

**The `env` entry.** No log search is needed here. Entries under `env` returned by `settings.read` don't turn into environment variables, just as permission rules returned there go unchecked on tool calls. Either belongs in a settings file. Because hers is an environment variable, Dana can also use `$.env.set`, and she does.

**The second key.** She starts a session with `claude --debug-file ./mod-debug.log --plugin-dir ./first-mod` and finds the key named in this line:

```text
settings.read: the answer for <key> is no value the key can hold; the settings' own value stands
```

Some hook returned a value that didn't match the key's schema, perhaps the wrong type or out of range. Claude Code refused only this key. The "settings' own value" is what the settings sources merged to before hooks answered. Dana compares her value with the key's settings reference entry. Had it been invalid, she would return an allowed one. It is valid, so the bad value comes from a different mod's `settings.read` hook. She turns off other mods one by one, writing a new log each time and searching for the same line until it disappears.

**The third key.** No log line mentions it. Dana inspects the mods that run before hers for a `settings.read` hook that changes the key. Finding one would mean turning that mod off, or asking her administrator to if her organization deployed it. She finds none, so she sets the key in a settings file.